**Any open-source reference for a retail agent on Claude?**

*Hackathon this weekend! Our idea is an assistant for an online bike shop, and we haven't decided whether it helps the shoppers or the shop owner.*

Start with Anthropic's commerce agent use-case guide. It shows how to build shopping agents and merchant agents from an open-source blueprint, so either version of your idea has a starting point there: a shopping agent for the buyers or a merchant agent for the shop.

The blueprint runs on the Messages API, the Claude Agent SDK and Claude Managed Agents. The commerce agent guide is one of Anthropic's in-depth production guides to common Claude use cases.